**I'm writing an MCP client, and a server just asked it for `roots/list`. The user has a frontend repo and a backend repo open. What do I send back, and can it be more than one?**

Yes, it can list several. A Model Context Protocol (MCP) client answers `roots/list` with a `ListRootsResult`, whose `roots` field is an array of `Root` objects. Each `Root` stands for a directory or file the server can operate on. For your two repositories the result looks like this:

```json
{
  "roots": [
    { "uri": "file:///home/user/repos/frontend", "name": "Frontend Repository" },
    { "uri": "file:///home/user/repos/backend", "name": "Backend Repository" }
  ]
}
```

`ListRootsResult` is deprecated as of protocol version 2026-07-28, and it stays in the specification for at least twelve months.